"Fifteen everyday apps now connect to Claude" is the title of an entry in Anthropic's Claude changelog. It announced that Claude connectors, the links between Claude and outside services, now reach apps that people use outside work. The entry is filed under the Claude product and the Plugins feature. Its summary line names four of the apps, AllTrails, Instacart, Spotify and Uber, and says there are eleven more.